**Design note: environment for a non-interactive Claude Code job**

This note records four choices for a job that runs Claude Code locally in non-interactive mode (the `-p` flag).

```bash
export CLAUDE_AGENT_SDK_DISABLE_BUILTIN_AGENTS=1
export BASH_MAX_TIMEOUT_MS="1800000"
export API_TIMEOUT_MS="1200000"
```

**Subagents start from a blank slate.** `CLAUDE_AGENT_SDK_DISABLE_BUILTIN_AGENTS=1` disables every built-in subagent type, such as Explore and Plan, and it applies only with `-p`. It removes `general-purpose` too, the subagent that runs when an Agent tool call leaves out `subagent_type`. Such calls now fail with `subagent_type is required`.

**The model may give a command up to 30 minutes.** `BASH_MAX_TIMEOUT_MS` is the largest timeout, in milliseconds, that the model can set for a foreground Bash or PowerShell tool command; the default is 600000 (10 minutes). The effective ceiling is the larger of this value and `BASH_DEFAULT_TIMEOUT_MS`. We stay under 2 hours because a longer ceiling would also become the maximum time limit for background commands in unattended sessions (a limit that requires v2.1.285 or later).

**The API timeout stays positive.** With a positive `API_TIMEOUT_MS`, every attempt at a non-streaming request must finish within it, here 20 minutes. We rejected `0`: it removes the limit on v2.1.305 or later, but a non-streaming attempt in a local session would still time out after 300 seconds.

**Helper scripts check `CLAUDECODE`.** Claude Code sets it to `1` in Bash and PowerShell tools, tmux sessions, hook commands, status line commands, and stdio MCP server subprocesses. IDE extensions set it in their integrated terminals as well. A script that must know it was spawned directly by a tool call or hook, and isn't inside a stdio MCP server that Claude Code started, uses `CLAUDE_CODE_CHILD_SESSION` instead.